**One big helper or many tiny ones?**

Noor edits a company blog and is deciding how much ground one set of custom instructions for Claude, called a skill, should cover. She could write one for all marketing work or a separate one for each small chore.

Anthropic's November 19, 2025 article "How to create Skills: Key steps, limitations, and examples" recommends aiming for single-purpose skills and gives three examples to mark the range:

- Too broad: "Content marketing helper."
- Right size: "SEO optimization for blog posts."
- Too narrow: "Add meta descriptions."

The middle example works for two reasons. It is focused enough to carry specific instructions, and it is broad enough to be reused. Noor can hold her own candidates against both tests before she writes the description.